The Flipsnack connector for Claude can generate the HTML embed code for a flipbook collection in a user's Flipsnack account. The code can use fixed dimensions or responsive dimensions, and it can set a starting page. Flipsnack is a platform for creating, publishing and sharing digital flipbooks; its connector requires admin access to a workspace on a paid plan.